**Decision guide: matching a TikTok advertising task to the Markifact plugin**

An advertiser who wants to handle TikTok Ads inside Claude can check a task against the listing for TikTok Ads by Markifact, a Claude marketplace plugin for creating, managing and reporting on those ads. The answers here rest on what Markifact states about its TikTok Ads MCP, the part of the plugin that carries out the work.

*Is the task to set up something new?* Campaigns, ad groups, video ads and image ads are all on Markifact's list of what the MCP builds.

*Is the task to adjust advertising settings?* Budgets, statuses and targeting are the three areas that Markifact says the MCP manages. Changing the amount of a budget or revising a targeting choice falls in this group.

*Is the task to look at results?* The MCP pulls reports, and Markifact names GMV Max reports as being among them. An advertiser who needs GMV Max reporting alongside other TikTok Ads reports is asking for something that the listing covers.

*Does the advertiser want to review changes before they take effect?* Markifact's listing states that every change waits for the user's approval. Someone who asks for an image ad to be built, or for a status to be switched, has to approve that change before it goes ahead.

The plugin's marketplace page is claude.com/marketplace/plugins/tiktok-ads-by-markifact.